An automation engineer wants to watch an AI operate a desktop computer, and she wants a ready environment for it instead of assembling one herself. She has also heard that the tool format has a newer shape and wonders whether an example covers it.

The Computer Use Demo in Claude Quickstarts (anthropics/claude-quickstarts on GitHub) supplies an environment and tools that Claude can use to control a desktop computer. The project is containerized and demonstrates Claude's computer use capabilities. It includes support for the `computer_toolset_20260801` toolset shape, which the repository's README calls the latest. In that shape, every computer action is a member tool, and the model calls it by name.